**We sell an assistant that answers questions about each customer's own company documents. Since the scope is that narrow, can we call it non-promptable?**

Narrow scope alone doesn't qualify. Claude Platform classifies offerings built on Claude as promptable or non-promptable, and a domain or company-data assistant is non-promptable only if it does all of the following:

- It answers solely from sources that you control.
- It checks each reply against those sources.
- It declines everything else.

The assistant is promptable if end customers can ask in their own words and get Claude's answers as written. That remains true when it covers just one field or only their company's documents. If your users type questions freely and see Claude's replies as written, treat the product as promptable.